In exchange for a contributor accepting its terms, Anthropic, PBC undertakes two limits on how it uses contributed work. The use may not be contrary to the public benefit, and it may not conflict with the company bylaws that were in effect when the contribution was made. The contributor's acceptance reaches future submissions as well as current ones. This exchange is set out in the Individual Contributor License Agreement, version 2.2, of the claude-code-playground project.